Approving every screenshot and mouse move was wearing out Aiko, who supervises an agent that renames layers in a design app. She wanted a prompt only when a key might be pressed.

The Anthropic Python SDK's beta computer toolset (`computer_toolset_20260801`) supports this through its `confirm` callback. The function receives a `BetaComputerConfirmContext`, reads the tool name from `context.member` and the arguments from `context.input`, and returns a `bool`:

```py
import json
from anthropic.tools.computer import BetaComputerConfirmContext

def confirm(context: BetaComputerConfirmContext) -> bool:
    # the `text` of a click, scroll or drag can press any key
    if context.member not in {"type", "key", "hold_key"} and not getattr(context.input, "text", None):
        return True
    return ask_user(f"Allow {context.member}?\n{json.dumps(context.input.to_dict(), indent=2)}")
```

`ask_user` is her own prompt, and `json.dumps` escapes non-ASCII and control characters. This pattern lets plain clicks through unasked, so on a desktop whose applications can send, pay or delete, a person should approve clicks too.